**An item with a path but no ID**

After setting `depth` on a memory store listing, a response can include an entry that has a `path` like `/projects/foo/` and lacks an ID. Nothing is stored as that entry; it substitutes for the deeper memories, at least one, whose paths begin with that value. It still occupies one slot of the page `limit`. The Claude API's beta List Memories endpoint calls this directory marker a `memory_prefix` item, and its object name is `BetaManagedAgentsMemoryPrefix`.